The 4D Framework, taught in Claude Academy's AI Fluency for Small Businesses course, divides working with AI into four dimensions. Delegation is deciding what is worth handing to AI in the first place. Description is communicating your vision so that the model can act on it. Discernment is judging what came back and feeding that judgment forward. Diligence is verifying the final product, attributing it, and owning it.